**In my MCP app, I figured I'd send the user's question to Claude first and let Claude look up the tools on the MCP server. Is that the right order?**

The order is the reverse: tool discovery happens before the request to Claude. In an application using the Model Context Protocol (MCP) with Claude, your server receives the user's query and then needs to know which tools it can send along. It asks the MCP client, its bridge to MCP servers, for them. The client sends a `ListToolsRequest` to the MCP server and gets a `ListToolsResult` listing the available tools. After that exchange, your server sends Claude the user's query together with those tools.